**Availability of AI agents and knowledge-base operations in AI CRM by MakeBox**

Whether AI agents and knowledge-base operations are available in the AI CRM by MakeBox Claude directory profile is a question that the plugin of that name addresses with a dedicated component. AI CRM by MakeBox is listed in the Claude marketplace and works through MakeBox MCP. The component that explains this availability is `makebox-crm-ai-agents`.